An esports tournament organizer runs a TypeScript website, a C# match server and an old PHP registration page. A volunteer saw a Python demo in which the Claude SDK ran the whole call-a-tool, return-the-result cycle by itself, and now wants the same thing in each codebase. Copying the Python method name fails, because each language spells it its own way.

The feature is the tool runner, which drives the tool-use loop for functions the developer supplies. Every SDK below exposes it on the beta messages client:

| Language | Entry point |
|---|---|
| TypeScript | `client.beta.messages.toolRunner()` |
| C# | `client.Beta.Messages.ToolRunner()` |
| PHP | `$client->beta->messages->toolRunner()` |
| Python | `client.beta.messages.tool_runner()` |
| Java | `client.beta().messages().toolRunner()` |
| Go | `client.Beta.Messages.NewToolRunner()` |

Go adds a `New` prefix, Java uses method calls for `beta()` and `messages()`, and only Python uses an underscore.